Two teams at a solar installer share agents. After the permits team's form-checking agent was added as a helper to the main planning agent, every attempt to start a planning session came back as a 400. The planner's own tools hadn't changed.

Claude Managed Agents (beta) refuses a new session when a custom tool is named `ant__...`, and the check reaches past the session's agent. It covers three places:

- the session's agent, after any overrides;
- each agent in its roster, the agents a coordinator can delegate to;
- each agent in `workflows.predefined_agents`, the agents a dynamic workflow run can use.

Inspect the form-checking agent's tools. If one has the prefix, update that agent with a `tools` list that renames or removes it, the only kind of update such an agent accepts. Sessions that already exist keep going.